**Worked example: shortening a demo with the Tella connector for Claude**

Suppose a founder has recorded a 10-minute product demo in Tella and wants a finished version about 2 minutes long. The Tella connector lets her make the edits by chatting with Claude.

*Step 1: clean up.* She asks Claude to remove the silences, filler words and mistakes. The connector's clean-up feature handles all three in one request, so she does not need a separate message for each.

*Step 2: remove a topic.* Partway through the demo she discussed prices, and she no longer wants that portion. The connector supports editing by transcript, meaning that a passage is identified by what was said in it. She types the sentence that Tella's marketplace listing uses as its illustration: "cut the part where I talk about pricing". According to the listing, Claude finds that part and removes it. She could also quote the transcript to mark a section for cutting.

*Step 3: reach the target length.* She asks Claude to tighten the recording into a 2-minute cut, and afterwards to trim one clip.

The connector's editing tools include `cut_clip`, `cut_clip_by_transcript`, `delete_clip`, `apply_video_edits` and `auto_crop`. Her own requests stay in plain language throughout.

*Step 4: finish and share.* She has Claude set a thumbnail, add a colleague as a collaborator and export the finished video. The connector allows all three without leaving Claude.